**Seeing cache writes by lifetime in Claude Code telemetry**

To tell how Claude Code's cache writes divide by cache lifetime, look at the OpenTelemetry `api_request` event. Since the October 14, 2026 release, version 2.1.300, it has carried one token field per lifetime:

```text
cache_creation_5m_tokens
cache_creation_1h_tokens
```

For anyone reading traces instead of events, the release added attributes from OpenTelemetry's GenAI semantic conventions to trace spans. Among them were `gen_ai.conversation.id`, `gen_ai.tool.name`, `gen_ai.provider.name` and `error.type`.